Finance at a legal-document summarizer notices a charge for a request that produced an empty summary, yet the error log shows nothing for it. The product asks Claude for schema-shaped JSON through structured outputs on the Claude API.

The likely explanation is the stop reason `schema_enforcement_failed`, which models later than Claude 5.5 can return in the rare case that a response doesn't match the schema. It normally isn't an error. The HTTP status is 200, the response is billed, `content` can be empty, and the JSON can be cut short or missing altogether. Code that treats a 200 as usable data will miss it, so the app should read `stop_reason` and parse JSON only at `end_turn`.

What you receive differs on Amazon Bedrock, on message threads, in batch results and through OpenAI SDK compatibility. Bedrock, for example, returns a 400 error for a non-streaming request.